`ICustomizedVideoContainer` is the interface behind the SDK-rendered approach to custom UI in the Zoom Meeting SDK for Windows. The application supplies a Win32 window. The SDK creates a child HWND (a child window) inside it and renders video into that child through D3D11, the Direct3D API. The application's remaining job is placement: it calls `SetPos(RECT)` to position each video element. The Zoom plugin's Meeting SDK (Windows) skill sums up the division as the developer controlling layout and the SDK controlling pixels.

```
IVideoRenderElement::SetPos(RECT)
```